**Code review: provider blocks for the Anthropic Terraform provider**

The change below manages organization resources and Managed Agents resources on the Claude API, in a workspace that already exists, with the beta `anthropics/anthropic` provider. The `admin` profile comes from an `ant auth login` with the `org:admin` scope.

```hcl
provider "anthropic" {
  organization_id = var.organization_id
}

provider "anthropic" {
  alias           = "admin"
  organization_id = var.organization_id
  profile         = "admin"
  workspace_id    = var.workspace_id
}
```

**Blocking: remove `workspace_id` from the aliased block.** A block that uses an organization-level credential can't set it. There is an exception from provider 0.2.0 for an API key that isn't scoped to a workspace and isn't an Admin API key, which acts in the named workspace. An `org:admin` login is not that case.

**Approved: the two-block layout.** An `alias = "admin"` block with `organization_id` and a `profile` is the right shape for holding both kinds. Confirm that each organization resource, and each organization data source too, sets `provider = anthropic.admin`.

**Approved: no secrets in either block.** Keys and tokens written there would end up in a saved plan.

**Add to the run instructions: the unaliased block depends on the shell.** At a terminal it follows the active `ant` profile, so the workspace login must be active rather than `admin`. Since it sets no `profile`, an exported `ANTHROPIC_API_KEY` or `ANTHROPIC_AUTH_TOKEN` would also replace that login without notice. The aliased block is protected from this because it sets `profile`.

**Add to the run instructions: gateways.** Anyone whose `ANTHROPIC_BASE_URL` names a proxy or gateway should prefix each Terraform command with `env -u ANTHROPIC_BASE_URL`. Otherwise the provider can deliver the admin token to that address.